The most valuable part of a competitive analysis is the "so what", its strategic implications, so that part must be included and written concisely, with actions a reader can take. Feature comparisons belong in tables, and clear headers should mark each part of the document. Claude receives these output instructions from the competitive-brief skill when using Anthropic's product-management plugin.